**Is Pillow one of the third-party components in Anthropic's anthropics/skills repo? If so, which version, and under what license?**

Yes. The THIRD_PARTY_NOTICES.md file in the anthropics/skills GitHub repository, which gives attribution notices for third-party software that may be contained in portions of the product, lists Pillow 11.3.0. It appears under the MIT-CMU License (HPND), and the file reproduces that license's text after the listing. Three copyright statements accompany the entry. Secret Labs AB holds copyright for 1997-2011, Fredrik Lundh and contributors hold it for 1995-2011, and Jeffrey A. Clark and contributors hold it for 2010. Pillow 11.3.0 is the only component that the file places under the MIT-CMU License (HPND) heading.